Getting `passengers: 2` from Claude, rather than `"two"` or `"2"`, depends on a compilation step. The Claude API converts the JSON Schema in a tool's `input_schema` into a grammar, and it does this with the pipeline that structured outputs, the feature for validated JSON responses, also relies on. A developer requests this step per tool by adding `strict: true` to the definition, and the feature is called strict tool use. Its guarantee of type-safe parameters applies when the stop reason is `tool_use`.